**Incident review exercise: a new route cut off the other MCP servers**

*Scenario.* In this practice case, an engineer adds an OAuth authorization server to a Claude Enterprise MCP tunnel deployed with Helm. The server uses `https://` with a private certificate authority (CA) that isn't in the proxy's image, and its address is outside the RFC 1918 private ranges. The chart's egress policy is on. The route entry is correct:

```yaml
gateway:
  config:
    routes:
      docs: http://docs-mcp.example.corp:8080
      auth: https://sso.example.corp:8443
```

Three accompanying edits put the other servers at risk, because all routes share the proxy settings.

*Finding 1: allowed addresses.* The engineer set `upstream.allowed_ips` to a single range for the authorization server. This list replaces the RFC 1918 default, so the range that `docs` uses was dropped. The corrected list has the narrowest range covering the authorization server plus the ranges of the other servers.

*Finding 2: egress.* The top-level value `networkPolicy.egress.mcpServers` was empty, and the engineer added only the authorization server. Adding it was required, but a first entry ends the default rule that allows all pods in the release's namespace. The other servers had to be listed as well.

*Finding 3: CA bundle.* The bundle named by `upstream.tls.ca_file` was overwritten with only the new CA. The bundle, mounted in the proxy's container, must hold the new CA and keep every CA that it already had. For a public CA, or one added to the proxy's image, the change would have been `upstream.tls.include_system_cas` set to `true`.

*Follow-ups.* Edit the existing `upstream` key under `gateway.config` instead of adding another. Repeat the steps and apply the change on each cluster that runs the tunnel stack. Teams on Argo CD turn off automated sync while doing so.